**Does Anthropic supply the OAuth client ID for the Google sign-in? We're rolling out Claude Desktop on 3P against Vertex AI and I can't find where to request one.**

There is nothing to request. For in-app Google sign-in, where users sign in with their Google account inside Claude Desktop on 3P to reach Google Cloud's Agent Platform (formerly Vertex AI), Anthropic neither provides nor operates an OAuth client. You create the client yourself in your own Google Cloud project. Then you put its client ID and client secret into the managed configuration that you push to users' machines. That configuration is the whole device-side job, since this sign-in method needs no per-device preparation.